Two Admin API keys under the same Claude Enterprise parent organization may see different sets of groups, the objects that tie members to custom roles. Groups are shared by the parent and all organizations beneath it. A key working across all of them reaches every group, while one issued for a single organization reaches those available to that organization. The narrower key is still allowed to hold the role-based access control scopes, `read:rbac_groups` and `write:rbac_groups`.